Anthropic's product-management plugin contains a metrics-review skill that recommends two checkpoints for OKRs (Objectives and Key Results). The first comes at mid-period, when the team reviews its OKRs and adjusts how effort is allocated if some Key Results are clearly off track. The second comes at the end of the period, when the OKRs are graded honestly. On the skill's scale, 0.0-0.3 means missed, 0.4-0.6 means progress, and 0.7-1.0 means achieved.